**How do I package and list a plugin when our Claude Desktop on 3P marketplace is hosted over HTTPS?**

Zip each plugin separately, with the plugin and its `.claude-plugin/plugin.json` at the root of the archive. Then list the archive in `marketplace.json`, the marketplace's catalog file, giving its `url` and its `sha256`, the 64-character hex SHA-256 of the zip:

```json
{
  "name": "acme-internal",
  "owner": { "name": "Acme IT" },
  "plugins": [
    {
      "name": "expense-policy",
      "description": "Answers questions about Acme travel and expense policy",
      "source": {
        "source": "archive",
        "url": "https://plugins.acme.example.com/claude/expense-policy-1.3.0.zip",
        "sha256": "<SHA-256 of the zip>"
      }
    }
  ]
}
```

Replace the placeholder with the real digest, and serve the zip from the same HTTPS origin as the catalog.